**Speed and database design in Anthropic's example user API prompt: what's covered?**

Five performance considerations appear in the sample REST API prompt for Claude Code in Anthropic's guide "Scaling agentic coding across your organization." They are database connection pooling, efficient query patterns with proper indexing, response caching where appropriate, request timeout handling and memory usage optimization. Caching is qualified by "where appropriate," so it is not requested for every response.

On the database itself, the prompt's instruction reads: "Create PostgreSQL tables with proper indexing, constraints, and relationships. Include migration scripts for easy setup."